Priya runs a small bookkeeping software company and wants an agent to handle part of her product, but she has never built on Claude Managed Agents (CMA) and wants a guided path. Anthropic's GitHub repository anthropics/launch-your-agent offers one. It contains launch-your-agent, a Claude Code skill that helps a technical founder build an agent on CMA, whether that agent is an internal worker, a piece of the product or a customer-facing agent, and whether it is recurring or one-off. The flow runs in order: interview, build kit, launch, eval, iterate, and then a scheduled deployment when the agent should run on a clock. To start, she clones the repository and opens Claude Code inside it:

```bash
git clone https://github.com/anthropics/launch-your-agent.git
cd launch-your-agent
claude
```

She then types `/launch-your-agent`.